**Finding the rule that stopped a running watch**

Type `/permissions` in a terminal session, or open your settings files, when you need to see which rule ended Claude's follow-up on a pull request. In Claude Code, a watch started by `/ship` or `/steward` stops once a deny rule applies to a command that it runs. Versions before v2.1.331 report this as `a deny rule now forbids a command that the watch runs`. From v2.1.331 on, the `Stopped watching` line says `a deny rule now blocks a command that the watch runs`.